An event-ticketing company runs a seat-map describer, a refund-email drafter and a venue FAQ bot, each in its own Claude Platform workspace, and Anthropic stores no prompts or responses for any of them. The developer of the FAQ bot wants the company's encryption key on that product alone and fears the other two would have to change as well.

They don't. An organization on legacy zero data retention (Legacy ZDR) can adopt customer-managed encryption keys (CMEK) one workspace at a time. In the attach step of CMEK setup, the developer switches the FAQ bot's workspace to **Standard data retention** (30 days), attaches the key, and accepts the data retention terms. The seat-map and refund workspaces keep Legacy ZDR.

The switch is one-way for the FAQ bot's workspace: with the key attached, retention there can't be turned off.